**Getting `workspace_policy_violation` when detaching my bucket from an EFS workspace. Cause?**

Your organization's policy conflicts with the request. In Enterprise Frontier Safeguards (EFS, in beta), the Admin API request that detaches a customer-owned Amazon S3 bucket sets `inference_data_privacy.safeguards_storage` to type `internal` and `inference_data_privacy.human_review` to type `enabled`. For a workspace that keeps Sealed Safety Data, Anthropic refuses that request with `workspace_policy_violation` in either of two cases: the policy requires customer-owned storage, or the policy requires Anthropic Human Review to be off.

The fix is on the policy side. Change your organization's policy first, and send the detach request after that.